Mateo's team moved its mobile app to a new project in their error tracker. He changed the project name in the config file, but the weekday report still covers the old one.

A Claude Managed Agents deployment keeps the values it was created with: the agent version, the environment ID, the `vault_ids` and the first message. In the Sentry triage quickstart from Anthropic's claude-quickstarts repository, one command refreshes them:

```bash
./agents/setup.sh
```

The script publishes agent changes with `ant apply`. When `.env` has a deployment ID, it then runs `deploy.py`, which calls `deployments.update` to re-pin the agent to its latest version. That same call resends the environment ID, `vault_ids` and first message. The resend matters after recreating a vault or environment, or, as in Mateo's case, after changing the org or project in `sentry-config.json`.